**Seeing what the grader was given**

Checking a single trial of a Claude API eval means looking at the conversation, the tools that were called and what they returned, any errors, and also what went into and came out of the grader. A reader of the lite report reaches this material through the link on a case's row, while the full viewer displays it under the Transcripts tab. The record behind both, kept per (case, rep), is the full trajectory.